**The weather service is down: what does Claude receive?**

Your code runs a client tool at Claude's request, and the backend fails with HTTP 500, leaving no temperature to report. The next Claude API request still needs a reply to that call, so it carries the error text in a `user` message:

```json
{"type": "tool_result", "tool_use_id": "toolu_01A09q90qw90lq917835lq9", "content": "ConnectionError: the weather service API is not available (HTTP 500)", "is_error": true}
```

The block is an ordinary `tool_result`, and the field that labels it as a failed execution is `"is_error": true`.